**How do I swap out Claude Code's spinner entirely from a mod?**

I don't want to decorate it. I want my own line in its place.

**Answer:** Return your own tree of elements from the `ui.render` hook and don't call `next`. Claude Code then draws your tree where its own drawing would be:

```javascript
let calls = 0 // another hook in the mod increments this

on('ui.render', { component: 'Spinner' }, async ($, e) => {
  const { Text } = $.ui.resolve(e)
  return Text({ children: ['Claude has made ' + calls + ' tool calls'] })
})
```

While Claude works, a line such as `Claude has made 2 tool calls` shows and the spinner doesn't. The `AskUserQuestion` dialog is an exception, since a `ui.render` hook can't replace it.